# Protocol-Level Statelessness in the Model Context Protocol

SEP-2575, "Make MCP Stateless" (created 2025-06-18, status Final), is the Model Context Protocol (MCP) proposal that removes the initialization handshake between client and server. It is preserved as a historical record of the accepted design. Later protocol changes are not reflected in it, and the current MCP specification holds the authoritative requirements.

The proposal borrows Wikipedia's definition of a stateless protocol. Under that definition the receiver must not hold on to session state from earlier requests. The sender supplies whatever session state is relevant, so that each request can be understood in isolation.

Stateful applications can still be built on such a protocol. HTTP is stateless, and most of the web runs on it. The restriction concerns where state lives: it cannot exist in the protocol itself. A request should spell out the state it depends on or, failing that, carry a reference to state that the server or the client tracks.

Sessions were part of the proposal's first form, which included dedicated `sessions/create` and `sessions/delete` RPCs to manage the lifecycle of a logical session. That topic moved to a separate proposal, SEP-2567, which proposes eliminating sessions altogether in favor of explicit state handles. The move agrees with the sessions-vs-sessionless decision of the MCP Core Maintainers.

Removing the handshake has one security consequence. With no session handshake, each request must be authenticated and authorized independently, and implementations **MUST** ensure that dropping the initialization phase does not let authentication be bypassed. SEP-2575 states that it adds no security concerns beyond per-request authentication.